**When the Claude Code sign-in screen in VS Code reports a refused request**

A VS Code user who sees the Claude Code sign-in screen reporting a refusal should look up the error that appears in the conversation. Selecting **Cancel** comes first. After that, find the conversation's error message in the table of the Claude Code error reference and follow the step or section listed for it. The sign-in screen's wording in this case is `The last request was refused`.